"Unified Claude: Security and admins Q&A session" is a webinar from Anthropic that is available on demand. Its intended audience is admins and security teams. In it, members of Anthropic's team give guidance on how to migrate an organization to unified Claude before the separate chat and Cowork experience is deprecated. The featured speakers are Amelia Pedone (Customer Success, Anthropic) and Abel Ribbink (Applied AI, Security, Anthropic).